**What fine-grained tool streaming skips**

Fine-grained tool streaming delivers a tool's input to your client while Claude is writing it. The server neither buffers the JSON nor checks it first. It is a variety of message streaming in the Messages API, where responses arrive incrementally as server-sent events. One exception applies on models later than Claude 5.5: input for a strict tool, one whose inputs must follow its JSON Schema, can come in larger parts or all at once.